A 429 response from the Claude Messages API can point to spending, and the limit involved may come from either of two places. An organization that has gone past the monthly API usage threshold for its API tier receives `enforced_spend_limit_reached`. One that has hit the spend limit set by its contract receives `contract_spend_limit_reached`. Since the status is identical, `error.details.error_code` is what distinguishes them.